**What would I have to change to take Anthropic's Go memory tool example from demo to production?**

Two things: the storage and the path checks. The Go example, like the PHP and Ruby ones, uses an in-memory store so that it stays self-contained. The store reads the `command` field from the `input` of Claude's `tool_use` block, dispatches on it, and returns the recommended strings. An incoming `input` looks like this:

```json
{"command": "view", "path": "/memories"}
```

Replace that store with storage of your own, for example a per-user directory or keys in a database. Then add path validation, which these demonstration stores skip. A production handler for Claude's memory tool has to reject every path outside `/memories` to protect against path traversal.